A legal operations manager named Tomás learns that his company has just opened an office in Singapore. The company description that his team's legal assistant plugins rely on was written before the move, and he needs to correct it.

That description is the Company Profile, a file shared by all Claude for Legal plugins, and there are two ways to update it. Tomás can edit the file directly, for example by adding SG to the line labeled "Jurisdictions we operate in". He can also re-run the setup command from a plugin:

```
/cold-start-interview
```

He does not need to remember which plugin wrote the profile originally, since any Claude for Legal plugin's `/cold-start-interview` will do. Because the plugins all read this one profile, the shared facts are corrected in a single place.